`helpers/` is the folder where the Zoom Video SDK for Windows keeps its helper headers. The partner-built Zoom plugin's API reference lists twelve. Ten follow the pattern `helpers/zoom_video_sdk_<name>_helper_interface.h`, while the command channel and raw audio sending headers omit the `_helper` part.

```cpp
#include "helpers/zoom_video_sdk_user_helper_interface.h"
#include "helpers/zoom_video_sdk_audio_helper_interface.h"
#include "helpers/zoom_video_sdk_video_helper_interface.h"
#include "helpers/zoom_video_sdk_share_helper_interface.h"
#include "helpers/zoom_video_sdk_chat_helper_interface.h"
#include "helpers/zoom_video_sdk_recording_helper_interface.h"
#include "helpers/zoom_video_sdk_livestream_helper_interface.h"
#include "helpers/zoom_video_sdk_livetranscription_helper_interface.h"
#include "helpers/zoom_video_sdk_cmd_channel_interface.h"
#include "helpers/zoom_video_sdk_phone_helper_interface.h"
#include "helpers/zoom_video_sdk_audio_send_rawdata_interface.h"
#include "helpers/zoom_video_sdk_video_source_helper_interface.h"
```